**Q: I came back from a long lunch and Claude Code suggested I run `/clear`. Why did it do that?**

That is the idle-return prompt, added in Claude Code 2.1.84. It nudges users who return to a session after 75 or more minutes to run `/clear`. Its purpose is to reduce unnecessary token re-caching on stale sessions.

The same release added another timed notice that you may run into. When a background bash task appears stuck on an interactive prompt, Claude Code surfaces a notification after about 45 seconds.